Pushing one kind of creative value harder can cost another, and bringing AI into the work changes the kinds of value involved. Both ideas belong to the Creative Value Lens, a tool in the Claude Academy course AI Fluency for Creative Work. Its dimensions, Creative Expression, Human Connection and Distinctiveness, push and pull on one another, and understanding that interaction is one of the lesson's goals.